**Is `contentMode` a top-level option?**

*PHP, Anthropic SDK, OpenTelemetry. I want content in the traces. Is it `openTelemetry: ['contentMode' => 'content']`?*

You're one level short. The Anthropic PHP SDK expects `contentMode` inside a nested `traces` array, which itself lives in the client's `openTelemetry` option. Setting it to the string `'content'` has the SDK record content in its OpenTelemetry traces.

```php
use Anthropic\Client;

$client = new Client(
    openTelemetry: [
        'tracerProvider' => $tracerProvider,
        'traces' => ['contentMode' => 'content'],
    ],
);
```

The path to remember is `openTelemetry`, then `traces`, then `contentMode`. In this example `tracerProvider` selects which OpenTelemetry tracer provider the client uses. It is a neighbour of `traces` in the options array, not a member of it. You pass the whole array when constructing `Anthropic\Client`.